**Prerequisites for CMEK with Claude Models on Google Cloud (Anthropic managed)?**

*Short version, please: key service and role.*

The key service is Google Cloud KMS. Claude Models on Google Cloud (Anthropic managed) uses Google Cloud KMS keys for customer-managed encryption keys (CMEK), meaning a key you create in your own cloud that Anthropic uses to encrypt certain data at rest.

The role is Claude Admin, whose identifier is `roles/claude.admin`. Whoever performs the setup has to hold it.

One step comes before either of those. CMEK is optional and has to be turned on for an eligible organization through your Anthropic account team. Choose the key carefully, because once it's attached you can't remove or replace it.